**Confident answers from stale pages**

An internal helper for a video-game support team searches a wiki, hands the results to Claude, and replies to agents. Lately it describes refund steps that were retired last year. The developer's first instinct is to rewrite the prompt.

The setup is retrieval augmented generation (RAG): documents are retrieved at runtime and supplied to the model with the query. How well RAG works depends on two things, the quality and relevance of the external knowledge base, and the quality and relevance of what actually gets retrieved for a given question.

Both deserve inspection. The team should clean outdated refund pages out of the wiki, then log which passages the search returns for failing questions before they go to the Claude API. A correct page that the search never returns does not reach the model.